Kenji has been handed a role ARN from a sister department's AWS account and asked to route the Claude apps gateway's Amazon Bedrock traffic through it. He needs the shape of the entry in `gateway.yaml`.

An upstream with an `assume_role` block does this on a gateway running Claude Code v2.1.281 or later:

```yaml
upstreams:
  - name: bedrock-isolated
    provider: bedrock
    region: us-east-1
    auth: {}
    assume_role:
      role_arn: arn:aws:iam::222222222222:role/claude-gateway-bedrock
      # external_id: ${BEDROCK_ROLE_EXTERNAL_ID}
```

Here `auth: {}` means the gateway's own role, which only calls STS to obtain credentials for the role in `role_arn`. Kenji uncomments `external_id` when the role's trust policy requires one. The `${BEDROCK_ROLE_EXTERNAL_ID}` form reads an environment variable at boot, and boot fails if it's undefined.